A repeated export of Claude Enterprise chats does not have to start from the beginning each time. The Compliance API's List chats endpoint returns the oldest values of the `order_by` field first and orders equal values by chat `id`, so the last page holds the most recent entries. With `order_by=updated_at`, remembering that position makes later runs incremental. The value to keep is the last page's `last_id`, and the request parameter that resumes from it, just as it advances between pages, is `after_id`.